**A scope change that replaces an existing connection**

A customer's approval creates a connection between their Claude organization and one of your user profiles, the records that stand for your customers. In Claude Platform's Linked billing beta, that connection gets replaced by a new one if you later extend the customer's scope to obtain a refresh token. The change that causes the replacement is going from `billing:attribution` to `billing:attribution offline_access`, that is, adding `offline_access` after the customer has linked.